**Last night we switched all production traffic to a different Claude model at once and got 429s, even though we were under our token limits. What happened?**

You likely hit a ramp limit, which caps how quickly your organization's token usage on a model can grow. A sharp jump in Claude API usage can trigger 429 errors even while you're below your input and output tokens per minute limits. Every model has its own ramp limit, so heavy use of the old model doesn't carry over to the new one. On the Messages API, `error.details.error_code` set to `ramp_limit_exceeded` confirms the cause. For future migrations, shift heavy traffic from one model to the other gradually.